Choosing between a 5-series Haiku, Sonnet or Opus model for a service that returns JSON response bodies? The supported candidates that can follow a schema sent with the request are `claude-haiku-5-5`, then `claude-sonnet-5`, `claude-sonnet-5-5` and `claude-sonnet-5-6`, and finally `claude-opus-5`, `claude-opus-5-5` and `claude-opus-5-6`. What these seven Claude models share is support for the stable Claude Platform feature known as structured outputs.